Graham is a photographer who has never signed up for Claude. A client mentioned using it, and he wondered whether Anthropic says anything to people like him, who have no account, about their personal data.

Anthropic published a Notice on Model Training with its December 17, 2024 Privacy Policy update, and in 2025 updated it and renamed it the Non-User Privacy Policy. The notice explained how Anthropic's large language models are trained and how personal data obtained from third-party sources may be used as part of training. It also described how personal data of individuals who are not registered users may incidentally be processed as part of Anthropic's services, and the privacy rights that such individuals may have. Graham should look for it under its newer name, the Non-User Privacy Policy.